A file resource's `mount_path` in Claude Managed Agents (beta) is resolved beneath the session's uploads directory, `/mnt/session/uploads/`. A file resource is an entry in the `resources` array that attaches an uploaded file to the session's sandbox when the session is created. The value supplied is joined onto the uploads directory, so this Python entry makes the file readable at `/mnt/session/uploads/data.csv`:

```python
resources = [
    {"type": "file", "file_id": "file_abc123", "mount_path": "/data.csv"},
]
```

The leading slash does not send the file to the top of the sandbox filesystem.